Deleting the storage destination is normally one way to clear the **Draining** status from a customer-owned Amazon S3 bucket that no workspace uses any longer in the Enterprise Frontier Safeguards (EFS) beta. One platform removes that option as soon as any workspace has used the destination, so the status stays and you should expect to retain both the bucket and Anthropic's access. That platform is Claude Platform on AWS.